**A hosted example asks for a skill that your server doesn't have**

Following the hosted Skills guide against a self-hosted Claude Managed Agents server, you reach an example that relies on a prebuilt skill. Such skills don't exist on your server, so the example can't be used unchanged. Give the agent a custom skill that you upload yourself. Gather that skill's files under one top-level folder, so that its main file has a path like `my-skill/SKILL.md`.